Over 100 turns, an agent that drops one screenshot per turn invalidates its prompt cache on each of those turns, while an agent that clears out many at 25-turn intervals makes only four such edits. That difference is why several screenshots should be removed at a time. Retaining the three most recent ones at each 25-turn cleanup is a reasonable default for screenshot pruning with the Claude API computer use tool. On models with preserved thinking, pruning invalidates later thinking and should be avoided.